Symbols are the Ruby type that the Claude Ruby SDK uses for Message Batch statuses and result types. A batch's `processing_status` is a Symbol such as `:ended`, and the `type` of each request's result is a Symbol such as `:succeeded` or `:errored`. Write comparisons and `when` clauses with the colon form, because a String like `"ended"` never matches.

```ruby
status = client.messages.batches.retrieve(batch.id).processing_status
status == :ended    # correct comparison
status == "ended"   # never matches
```